An aquarium-care app answers fishkeepers' questions through a single agent on Claude Managed Agents (beta). No helper agents are configured, so the developer assumes the design is lean. In the backend, however, each reply is sent to a second model call for grading, and low scores trigger a fresh session that answers again.

Those steps are extra passes even though they live in application code. For an agent handling one question at a time, a client-side re-check loop, another session or another model call that checks an answer, votes on it or requests a new one multiplies the cost of every answer, exactly as a roster of checker agents would. The advice to leave them out holds however strongly accuracy is stressed.

The developer removes the grading call and the retry session, then tells the agent in its `system` prompt to check its own work before replying.